**Automatic caching wastes writes on per-request endings**

Automatic prompt caching (top-level `cache_control` on the Claude API) puts its breakpoint on the last cacheable block. If the prompt ends in content unique to that request, such as retrieved rows, per-request context or a one-off question, the breakpoint lands after that content. Each call then pays the cache write premium on bytes that no later request reads, which is a pure surcharge. In the response `usage` object, `cache_creation_input_tokens` appears on every request while `cache_read_input_tokens` never covers the full shared prefix.